A backend engineer at a travel agency has a serializer that dislikes missing values: wherever it meets null, it writes an empty string. While reviewing saved Claude conversations she notices a summary block whose text came back as null, and her serializer is about to turn it into `""`.

That conversion has to be switched off for this block. In the Claude beta Messages API, a `compaction` block carries a summary of previous context, and a null `content` has a specific meaning: the compaction failed. The server treats such a block as a no-op, so it has no effect when sent back. An empty string, in contrast, is not allowed as `content`.

```json
{
  "type": "compaction",
  "content": null
}
```

She exempts the field from the cleanup rule, so that `content` is always either the summary string or null.